No separate watcher is needed for a Claude batch that was stopped early. Whether a batch runs to completion or gets canceled, it arrives at the same last status, so one polling loop covers both cases. The stopped batch may also be worth reading, since requests handled before the cancellation might have left partial results. In the Message Batches API, the path after a cancel call runs from `canceling` to a `processing_status` of `ended`.